Halfway through buying a Claude subscription, a novelist named Tomasz stops at a screen that asks him to pick between two options. He had expected one plan and one button.

Tomasz is signing up for the Claude Max plan, a paid plan for individual consumers, and Max comes in two usage tiers: 5x and 20x. Every subscriber chooses one of them. For a new user like Tomasz, the choice comes after selecting the Max plan option during onboarding and before entering payment information.

The same choice appears for people who already have a Claude account. Free users and Pro users log in, select "Upgrade to Max," and then pick either the 5x or the 20x usage tier before confirming.